From a two-line premise, a screenwriting tool asks Claude for scenes many pages long. Its prompts are tiny, so the developer is puzzled when a surge of writers triggers 429 errors about usage growing too fast.

Claude API ramp limits, which cap how quickly an organization's token usage on a model can grow, count input tokens and output tokens separately. A jump in generated text can hit the output side while input stays small. Switching models doesn't guarantee an exemption, because ramp limits can apply to any model.

The developer also plans a premium option that sends fast mode requests (`speed: "fast"`). Fast mode usage has its own ramp limits, separate from those for standard-speed usage of the same model. A long record of standard-speed traffic doesn't raise the fast mode ramp limit, so the premium option needs its own gradual increase.